What does your server send when a person has signed in with Claude from your connector but then refuses to give Claude access to their account? In this Claude Platform beta flow, a refusal on your permission screen is answered with a redirect. Take the destination and the `state` from the authorization request that Claude made, and not from your own request to `auth.claude.com`. As long as that saved request is under 30 minutes old, send the browser to Claude's `redirect_uri` with `error=access_denied`.